An onboarding assistant at a design agency needs to look things up in the company wiki, which sits behind a private MCP server with no public address. The developer figures that running the agent's tools on an office machine will put the wiki within reach.

That alone won't do it. In Claude Managed Agents (beta), Anthropic makes the connection to an agent's MCP servers. The worker, the program that runs bash and file tool calls in a self-hosted sandbox, does not. To reach a private server such as this one, the developer can use an MCP tunnel. A tunnel works with either option, so the assistant could stay in an Anthropic-run cloud environment. MCP tunnels are in research preview and require an access request, and they are available only on the Claude API.